**The per-app spend cap under Linked platforms**

**Linked platforms** in the Claude Console has a page for your app where a customer sets a spend cap for it. The cap belongs to Claude Platform OAuth linked billing (beta), in which the customer's organization pays for your app's Claude API requests. A cap set on that page replaces the default cap that the customer chose for all linked platforms. While your app isn't live, a cap can't go above $50 USD, and a `402 linked_organization_spend_limit_reached` refusal at that amount lasts until the next month begins (UTC).